**Claude Code's design principle**

Claude Code, Anthropic's agentic coding solution, rests on one key design principle: Claude needs the same tools that programmers use every day. According to Anthropic's September 29, 2025 article on the Claude Agent SDK, this means being able to find appropriate files in a codebase, write and edit files, lint the code, run it and debug it, sometimes repeating these actions until the code succeeds. Anthropic found that access to the user's computer through the terminal gave Claude what it needed to write code the way programmers do.